All outbound traffic at Tomás's agency passes through a proxy server that opens and inspects encrypted connections. As the network engineer, he wants to know whether Claude Desktop can work with Claude for Government under that arrangement before the rollout date is fixed.

Claude Desktop supports routing its traffic through the network's proxy server. Because his proxy inspects TLS, he should test on a pilot device before rollout and validate three things:

1. Sign-in, which takes place in the user's default browser.
2. Sending a message.
3. A shell command that Claude runs.

Tomás sets up one laptop behind the proxy, signs in with a test account, sends a message, and asks Claude to run a shell command. He approves the wider deployment once all three checks pass.